While updating a cost spreadsheet in December 2024, the founder of a language-tutoring startup found two different rates quoted for what looked like the same model. Both were correct, because Anthropic's December 3, 2024 announcement covered two versions of Claude 3.5 Haiku.

Anthropic lowered the price of standard Claude 3.5 Haiku to $0.80 per million input tokens and $4 per million output tokens. The new price applied across all platforms: the Anthropic API, Amazon Bedrock and Google Cloud's Vertex AI. Anthropic's stated reason was to make the model more accessible for a wide range of use cases.

The second rate belonged to the faster, latency-optimized version powered by AWS Trainium2 in Amazon Bedrock, offered at $1 per million input tokens and $5 per million output tokens. The founder's spreadsheet needed a separate row for each version.